A developer at a research hospital has been asked to explain, file by file, how a tool turns a drug idea into a finished study document.

The clinical-trial-protocol skill in Anthropic's anthropics/healthcare GitHub repository defines this in its Full Workflow Logic. It runs six steps, numbered 0 to 5, in order. Each step is mapped to a subskill file, a markdown file holding the instructions for that step:

- Step 0: `references/00-initialize-intervention.md`
- Step 1: `references/01-research-protocols.md`
- Step 2: `references/02-protocol-foundation.md`, for protocol sections 1-6
- Step 3: `references/03-protocol-intervention.md`, for sections 7-8
- Step 4: `references/04-protocol-operations.md`, for sections 9-12
- Step 5: `references/05-concatenate-protocol.md`, for the final concatenation

Step 0 collects the device or drug information and Step 1 researches similar trials and FDA guidance. Steps 2 to 4 write the twelve protocol sections, and Step 5 joins them.